ID-based pagination is the scheme the Admin API uses for member and invite lists in a Claude Enterprise organization. `limit` sets how many items a page holds, 20 by default and 1,000 at most. A request may add `before_id` or `after_id`, but never both. Each response supplies `first_id` and `last_id` for paging, and you continue until `has_more` is `false`.